Zoom Video SDK code that relies on JWT token signatures is untouched by Zoom's JWT deprecation, which is narrower than the name suggests. REST API apps are the ones expected to move, to Server-to-Server OAuth, fetching tokens with three credentials:

```javascript
const token = await getServerToServerToken(accountId, clientId, clientSecret);
```

As the Zoom plugin's `build-zoom-rest-api-app` skill in anthropics/knowledge-work-plugins explains, the only thing deprecated is the Marketplace "JWT" app type for REST API access.